# How to add the Anthropic Java SDK and its MCP helpers to a Maven project

These steps set up a Maven build that calls the Claude API from Java and also uses the SDK's client-side MCP helpers.

**1. Declare the main library.** Its group ID is `com.anthropic`, its artifact ID is `anthropic-java`, and the version used here is `3.27.0`. If you only need to call the Claude API, this one dependency is the whole installation.

**2. Declare the add-on.** The client-side MCP helpers are not part of the main artifact. They are published separately as `anthropic-java-mcp`, under the same group. Cloud platform integrations are packaged the same way, as add-on artifacts.

```xml
<dependency>
    <groupId>com.anthropic</groupId>
    <artifactId>anthropic-java</artifactId>
    <version>3.27.0</version>
</dependency>
<dependency>
    <groupId>com.anthropic</groupId>
    <artifactId>anthropic-java-mcp</artifactId>
    <version>3.27.0</version>
</dependency>
```

**3. Keep both entries and match their versions.** An add-on goes next to `anthropic-java`, because the main artifact is where `AnthropicOkHttpClient` comes from. Whenever you change one version number, change the other to the same value. To install a different add-on, substitute its artifact name for `anthropic-java-mcp`.

**4. Create a client.** With the `ANTHROPIC_API_KEY` environment variable set, the following lines give you a configured client:

```java
import com.anthropic.client.AnthropicClient;
import com.anthropic.client.okhttp.AnthropicOkHttpClient;

AnthropicClient client = AnthropicOkHttpClient.fromEnv();
```

`fromEnv()` also recognizes `ANTHROPIC_AUTH_TOKEN` and `ANTHROPIC_BASE_URL`. The same three settings can arrive as system properties, named `anthropic.apiKey`, `anthropic.authToken` and `anthropic.baseUrl`.